**Q: I just installed Anthropic's Finance & Accounting plugin and I'm staring at an empty prompt. What can I actually type to get it going?**

The Finance & Accounting plugin, from Anthropic's anthropics/knowledge-work-plugins repository, provides five slash commands, which are instructions that begin with a forward slash:

- `/journal-entry` for journal entry preparation
- `/reconciliation` for account reconciliation
- `/income-statement` for income statement generation
- `/variance-analysis` for variance, or flux, analysis
- `/sox-testing` for SOX (Sarbanes-Oxley) compliance testing

In the README's examples, the command is followed by a topic and a period, as in `/reconciliation cash 2024-12`, which reconciles bank accounts for that sample month. Qualified financial professionals should review the results before they are used in financial reporting, regulatory filings or audit documentation.